**Checking progress while learning the Claude API**

Learners who want to test their understanding as they study the Claude API can do so eight times in one Claude Academy course. Seven of those checks are module quizzes, and the last is a Final Assessment, itself counted as a quiz. A completion badge is the final item in the outline, after that assessment. Two modules, "RAG and Agentic Search" and "Anthropic apps - Claude Code and computer use," list no quiz of their own. The course with this structure is "Building with the Claude API."